Refreshing an AWS token can be a foreground step or a background one, and Claude Code 1.0.53 gave each case its own helper script setting. When the refresh is a foreground operation like `aws sso login`, the setting to use is `awsAuthRefresh`. For a refresh that operates in the background with an STS-like response, the Claude Code setting is `awsCredentialExport`.